**Allowing `downloads.claude.ai` for Claude Desktop on 3P**

`downloads.claude.ai` is the host from which Claude Desktop on third-party (3P) downloads its VM workspace bundle and the Claude CLI binary. When those downloads keep failing, permit the Claude Desktop app itself to reach the host; access for browsers alone is not sufficient. The download follows the app's proxy settings. Where a proxy or secure web gateway inspects this traffic, confirm that files from `downloads.claude.ai` get to the device complete and unchanged.